When a site sends a one-time code to a user's email, a Team or Enterprise user can let Claude retrieve it from that connected app and present it for approval. The code doesn't vanish afterward: the chat keeps it, and so do compliance logs where the organization has them. This ability, which isn't offered in every organization, is Claude's sign-in code finding, controlled by the **One-time sign-in codes** setting.